Samir manages two Slack channels with opposite needs. In the leadership channel he wants the AI assistant silent unless called, and in the release channel he wants it to chime in freely about deployments.

Claude Tag, the Anthropic product that adds Claude to Slack, lets users steer its response behavior in plain language. Anthropic's article of August 13, 2026 gives two sample instructions that fit Samir's case. For the first channel: "Never respond here unless someone tags you." For the second: "Feel free to jump in on anything about the deploy pipeline." Standing instructions are among the things Claude uses when deciding whether to contribute.

There is also a setting. Any member can switch "Respond automatically" off, and Claude then speaks in that channel only when someone tags it.